**Two websites, two kinds of reach: where Claude Enterprise admin keys come from**

A program that manages a Claude Enterprise organization authenticates with an Enterprise Admin API key. The Admin API takes this key, the Compliance API takes it, and so does every other API that the Enterprise Admin API key scopes page lists. Each key carries scopes, the named permissions that decide what it can reach. How many organizations a new key covers depends on the website where it is created.

The first website is claude.ai. After signing in, an eligible owner opens **Organization settings**, then **API** (https://claude.ai/admin-settings/api-access), and finds the **Keys** section. There the owner clicks **Create key**, enters a name, selects scopes, and clicks **Create**. A key made this way serves that single organization.

The second website is admin.claude.com. Its API keys page, found under **Identity and access** at https://admin.claude.com/api-keys, is where keys that work across all organizations under a parent organization are created and deleted. Two conditions open this route: the parent organization is enrolled in Centralized Management, and it includes a Claude Enterprise organization. When either condition is unmet, each organization gets a key of its own.

Older keys are an exception to this split. A key created earlier in claude.ai or the Claude Console that already works across all organizations keeps that access.

| Created at | A new key covers | Condition |
| --- | --- | --- |
| claude.ai | One organization | Primary owner or organization owner role |
| admin.claude.com | All organizations under the parent | Centralized Management, with a Claude Enterprise organization included |